**Question:** QC cutoffs for cells and peaks before PeakVI?

**Answer:** Three thresholds appear in the PeakVI reference of the scvi-tools skill in Anthropic's Bio-Research plugin, which covers single-cell ATAC-seq analysis. Cells are kept if they have more than 500 peaks. Cells with 50,000 or more peaks are removed as potential doublets. Peaks are kept if they are accessible in at least 10 cells. The `n_peaks` column holds peaks per cell and is copied from scanpy's `n_genes_by_counts` metric.

```python
sc.pp.calculate_qc_metrics(adata, inplace=True)
adata.obs['n_peaks'] = adata.obs['n_genes_by_counts']

adata = adata[adata.obs['n_peaks'] > 500].copy()
adata = adata[adata.obs['n_peaks'] < 50000].copy()  # Remove potential doublets

sc.pp.filter_genes(adata, min_cells=10)
```

Although the last function is named `filter_genes`, on this matrix it filters peaks.